**Runbook entry: a concurrent Claude app eval runs into rate limits**

*When this applies.* A Python eval runner is sending test cases to a Claude-powered app in parallel. The log fills with 429 (rate limit) or overloaded errors, and either the batch collapses or the cost is higher than expected.

1. **Confirm that in-flight requests are bounded.** Concurrency is what lets a full pass finish in minutes, so dropping to serial execution is the wrong fix. Cap simultaneous requests near the account's rate limit, for example with an `asyncio.Semaphore`:

```python
import asyncio

sem = asyncio.Semaphore(MAX_IN_FLIGHT)  # set near the account's rate limit

async def run_bounded(case):
    async with sem:
        return await run_case(case)  # the runner's own function
```

2. **Look for a retry loop with no delay.** Retrying instantly under rate limits multiplies cost without any visible sign, and one passing 429 can end up tearing down the whole batch. Replace the loop with jittered backoff, meaning a wait with random variation before each retry, and put a cap on the number of attempts.

3. **Remember that timed-out calls may still be running.** A per-case wall-clock ceiling, the hard limit on a case's total time, gives back the slot and halts further retries. It cannot abort the underlying request, which may carry on in the background.

4. **Reconcile the spend.** Harness failures can be logged to an errors sidecar, a file kept apart from `results.jsonl`. When a failed attempt's call did complete, its error row carries `model` and `usage`. Add that `usage` to the run's total, because a call that was billed and then failed is still money spent.